**A Conversation About a Homegrown Eval Runner**

Two engineers are preparing to hill-climb a document-summarizing app built on the Claude API, meaning they will edit it and rerun a fixed eval in rounds. Their runner, the script that executes the eval cases, was written in-house.

**Tomás:** The config names the model we want. Why should I run anything to check it?

**Wen:** The config records what we asked for. It can't tell us what answered. If the server silently substitutes another model, every comparison we make between rounds is invalid.

**Tomás:** So how do we find out?

**Wen:** One smoke case is enough. Send it, then look at `model` in the response. We do that before round 1.

**Tomás:** My last project never needed that step.

**Wen:** You used `runner-scaffold.mjs` there, the runner scaffold from the `/claude-api` eval workflows. It asserts the served model by default, and it asserts the retry behavior too. Ours is user-supplied, so both checks are our job.

**Tomás:** What does correct retry behavior look like?

**Wen:** There are two parts. When a request is retried, the runner backs off with jitter, which is random variation in the wait. It also counts the retry.

**Tomás:** We retry in a loop until the call succeeds, then record the result.

**Wen:** Then the retries are absorbed, and nothing in our output shows they happened. Add the jittered backoff and a visible count. After that, run the smoke case, and we'll have covered by hand the two things the scaffold would have asserted for us.